Prototypes from AI development tools often look generic and get thrown away: a PM builds one to communicate an idea, then an engineer rewrites all of it before it can ship. The cause is a fragmented design system, with components spread over GitHub repositories, Storybook instances and Figma files, typography in a Google Doc, and layout or spacing rules possibly in a wiki or one engineer's memory. This diagnosis, and the claim that it is a major obstacle to enterprises adopting such tools, comes from Anthropic's customer case study on StackBlitz's Bolt.